Sofia prototyped a conversation history panel in a Python notebook, but the product it belongs in is a TypeScript codebase. She budgeted a week to write her own transcript reader, or else to keep a Python helper running beside the app.

Neither is required. The TypeScript Claude Agent SDK, published as `@anthropic-ai/claude-agent-sdk`, has the same session management API as the Python package `claude-agent-sdk`, where these functions arrived in v0.1.51. Session management means the functions that list, read, organize and fork the conversation transcripts that the SDK writes to disk. What differs is the naming style: TypeScript uses camelCase. Python's `list_sessions()` is `listSessions`, `fork_session()` is `forkSession`, and the other functions follow the same convention.

```typescript
import { listSessions, forkSession } from "@anthropic-ai/claude-agent-sdk";
```

Sofia can carry her prototype's design over as it is, listing sessions for the sidebar and forking one when a user branches.